Privileged actions, such as generating credentials or deploying and hosting a wrapper, stay with a person, while the thinking, research and writing are handed to a skill whose output is artifacts. Standing up and hosting infrastructure falls outside what a Claude skill does. This division governs every rung of the access ladder in the Claude for Manufacturing custom-connector skill. The ladder's reference file says it is not a limitation: it matches the approval boundary used across the plugin, and it is the reason given for a connector skill being safe to ship.